"If I store it in the secrets store instead of a file, is it fine?" A developer of a podcast show-notes generator asked this about her Anthropic key. She wanted her agent to run its own summarizing calls to Claude from a shell script.

For Claude Managed Agents (beta), the answer is no. An agent should not be given an API key or an access token for the Claude API, and placing it in a vault, the Managed Agents place for keeping credentials, is not an exception.

The rule covers every environment, meaning every sandbox configuration an agent can run in. Tightening the network does not lift it: a cloud environment with `limited` networking falls under it just as one with `unrestricted` networking does. She should leave the Claude API key out of the sandbox and out of the vault, and give the agent only credentials its task needs.